Binder Gauntlet, the binder-design skill in Anthropic's anthropics/life-sciences repository, has two back-tests: one passes known binders and non-binders through its scoring screen, and the other computes developability descriptors for a reference panel of small proteins. Both were computed on the public PD-L1 sample target, using open tools, with no design session in the loop. The back-tests page says they should be read as a description of the instrument and a yardstick, not as evidence about any design panel.